**Weights, inference and what a Claude model knows**

A language model produces text by predicting the next token, a piece of text drawn from its vocabulary. For each prediction it computes a probability for every token it could output and picks from the top. Given `const x = await`, a well-trained model assigns high probability to `fetch` and almost none to `banana`. The numbers that produce this result are the weights, or parameters. There are billions of them, arranged in large matrices, and the input passes through them in a long chain of matrix multiplications.

Lydia Hallie, writing about Claude Code on claude.com on July 7, 2026, describes the weights as the place where everything the model "knows" lives. Claude's knowledge of TypeScript, popular frameworks and idiomatic Go was encoded there during training. Once training ends the weights are read-only, and no prompt, CLAUDE.md file or other context alters them. *Inference* is the name for using the model in this state, after training and with the weights fixed.

Context still has an effect, but a bounded one. A prompt steers the prediction without adding anything to the weights. A library that did not exist when the model was trained is absent from them. Placing its documentation in context lets Claude use it, which Hallie calls "steering, not teaching": the response is influenced for that request only, and the underlying model retains nothing.

The same mechanism accounts for hallucination, as when Claude confidently calls an API that doesn't exist. According to Hallie, the weights have produced a token sequence that looks plausible from training patterns. No lookup took place that could have failed.